The cloud administrator for an aquarium-care chat app assumes that every click in the web dashboard gets checked against her AWS policies. The app runs on Claude Platform on AWS, the Anthropic-operated platform reached through an AWS account. Then a teammate with a tightly restricted role reads her yesterday's token totals over the phone.

Her assumption holds for only part of the Claude Console. IAM actions for Claude Platform on AWS govern access where a page reads and writes its data through the AWS gateway. When a page, or just one part of a page, doesn't go through the gateway, its requests reach Anthropic directly and no IAM action check is applied. **Usage**, where the teammate found the totals, is such a page, whereas **Files** goes through the gateway. To predict what a policy controls, she should ask of each page and each part whether it uses the gateway.